# Questions and answers: finding things in the Anthropic Java SDK

**Does the Java SDK support Batch processing, and where?**
It does. Message batches have their own namespace, `client.messages().batches()`, where `client` is an `AnthropicClient`.

**How do I read the `request-id` header of a Messages call?**
Ask for a raw response by inserting `withRawResponse()` before `create`. The object you get has a `requestId()` method.

```java
import com.anthropic.core.http.HttpResponseFor;
import com.anthropic.models.messages.Message;
import java.util.Optional;

HttpResponseFor<Message> message = client.messages().withRawResponse().create(params);

Optional<String> requestId = message.requestId();
```

**What is that ID for?**
When you report a request to Anthropic, the report should carry it.

**`HttpResponseFor` and `HttpResponse` look alike. When do I see each?**
They share the package `com.anthropic.core.http`. `HttpResponseFor<Message>` is what the raw call above returns. `HttpResponse` is the binary response from methods whose results aren't necessarily parsed as JSON, such as `client.files().download("file_abc123")`.

**Can a downloaded file be written to an output stream of my choosing?**
Yes. `response.body().transferTo(...)` sends the content to any `OutputStream`. Wrap the download in try-with-resources. In this example `params` holds the download parameters and the stream is opened on the file at `path`:

```java
try (HttpResponse response = client.files().download(params)) {
    response.body().transferTo(Files.newOutputStream(Paths.get(path)));
} catch (Exception e) {
    throw new RuntimeException(e);
}
```